August 31, 2026, at 00:00 UTC, is the account creation cutoff to check when calling Claude Opus 5.5, Claude Sonnet 5.5, Claude Haiku 5.5, or Claude Fable 5.1 through the Messages API. An API account opened at or after that moment gets an error if it modifies the messages, tools, or system prompt preceding an earlier thinking block, the encrypted record of Claude's reasoning. An account opened before the cutoff doesn't face that check on those four models. Anthropic calls the check preserved thinking.